# Design note: levels of MCP control in Claude Code, October 2025

MCP is an open standard, and MCP servers supply tools to Claude Code. During October 2025, controls over those servers appeared at three levels, and one release extended protocol support.

**Individual user.** Version 2.0.10 (October 8, 2025) let a user enable or disable an MCP server in two ways: by @mentioning it, or in `/mcp`. The release also allowed PreToolUse hooks to modify tool inputs, added tab completion for shell commands in bash mode, and bound Ctrl-G to editing the prompt in the system's configured text editor.

**Team and repository.** The plugin system of version 2.0.12 (October 9, 2025) made marketplaces a source of MCP servers, alongside custom commands, agents and hooks. For team collaboration, `extraKnownMarketplaces` provided repository-level plugin configuration. The related commands were these:

| Command | Purpose |
|---|---|
| `/plugin install`, `/plugin enable/disable`, `/plugin marketplace` | Plugin management |
| `/plugin validate` | Validating plugin structure and configuration |

**Enterprise.** Version 2.0.22 (October 17, 2025) added support for an enterprise-managed MCP allowlist and denylist. Its other change was an IDE toggle to enable or disable thinking.

**Protocol support.** Version 2.0.21 (October 18, 2025) added support for the MCP `structuredContent` field in tool responses. It also introduced an interactive question tool, made Claude ask questions more often in plan mode, and offered Haiku 4.5 as a model option to Pro users.

An organization that wanted centrally managed lists needed 2.0.22, whereas a developer who only wanted to switch one server off had that ability from 2.0.10.